**How does an MCP server find out which repos or folders it's supposed to work on? Does the client call `roots/list` on it?**

The direction is the other way around. In the Model Context Protocol (MCP), `roots/list` is a request the server sends to the client, with the type `ListRootsRequest`. It asks for a list of root URIs, where a root is a directory or file for the server to operate on. A common case is a client supplying a set of repositories or directories the server should work with.

Before you build on it, note that `roots/list` is deprecated as of protocol version 2026-07-28. It remains in the specification for at least twelve months.